**Console trace view for a Managed Agents session**

The trace view is a live page in the Anthropic Console that exists for every Claude Managed Agents session (a session is a running agent instance inside an environment). It shows tool calls and messages as they stream in real time. Its address follows this pattern:

```
https://platform.claude.com/workspaces/{workspace}/agents/sessions/{session_id}
```

`{session_id}` is the session's ID and `{workspace}` is the workspace that owns the API key. Print the URL immediately after creating the session so the user can follow the work from the start.